# Briefing: warnings Claude gives at the lowest tiers of the manufacturing access ladder

Anthropic's Claude for Manufacturing plugin includes a `custom-connector` skill whose access ladder ranks seven ways to connect a plant system. Its two lowest rungs, Tier 6 (screen-level automation, or RPA) and Tier 7 (a scheduled export contract), can both fail without announcing it. The skill gives Claude specific duties for each.

**At Tier 6, get acceptance first.** Screen-level automation is recommended against. Claude reaches for it only if the customer has explicitly accepted how fragile it is and has confirmed that it is permitted under their vendor agreement. The warning must be plain: it will break, and it will break without a useful error.

**At Tier 7, spell out the freshness limit.** The export cadence caps how current the data can be, which means every figure the plugin reports is as of the last drop. For `daily-production-report` and `quote-build` that is fine. For diagnosing a live breakdown it is not. Claude says which skills degrade and by how much.

**Treat the freshness check as required.** Exports stop running silently. For that reason the freshness check in the `data-consolidate` skill is mandatory and not merely nice to have.

**Never leave the owner blank.** The export request names its owner as a role, for example "your ERP administrator", even if the individual is unknown. When the owner line of a spec is empty, there is nobody to call once the folder stops getting newer.